`get_segments_from_identifiers` is the function that the S&P Global plugin's `earnings-preview-single` skill (anthropics/financial-services repository) has Claude call for segment data. The parameters are `segment_type="business"`, `period_type="quarterly"` and `num_periods=8`. Claude immediately writes the result to `/tmp/earnings-preview/segments.csv`, whose columns are ticker, period, segment_name, revenue and source:

```
ticker,period,segment_name,revenue,source
D,Q3 2025,Dominion Energy Virginia,3311000000,get_segments_from_identifiers(identifier='D',segment_type='business',period_type='quarterly')
```